Capacity planning for a podcast production app has stalled on one cell of a spreadsheet. The engineer knows that show-notes requests will pull in the team's written procedure, but not when that happens or how many tokens to pencil in.

The procedure is the body of a `SKILL.md` file in an Agent Skill, which is Level 2 of the Skill's three loading levels. Level 2 instructions are loaded when the Skill is triggered, meaning a request matched the Skill's `description` and Claude read the file using bash. Their token cost is under 5k tokens. A request about something else, such as episode scheduling, doesn't trigger the Skill and carries only its name and description, about 100 tokens.

For the app's `claude-opus-5-5` calls, the engineer plans for under 5k tokens of instructions on show-notes requests. Longer material can live in bundled files that load as needed.